**How to prepare a Claude API gateway for preserved thinking**

A gateway that forwards other developers' requests to the Claude API has to respect the prefix check on models with preserved thinking, which include Claude Fable 5.2, Claude Opus 5.6 and Claude Haiku 5.5. That check fails when the system prompt, tools or earlier messages in front of existing thinking have changed. These steps cover the request path, the response path and testing.

1. **Forward the binding controls untouched.** The `anthropic-beta` header and the `thinking.block_binding` setting should reach the API just as the caller wrote them.
2. **Update any allowlist.** A gateway that accepts only known fields needs two new entries: the field `thinking.block_binding`, and the beta `thinking-binding-controls-2026-08-01` as a permitted value in `anthropic-beta`. Leaving them out means users have no way to choose `"drop_block"`.
3. **Keep the header with the setting.** Stripping the beta header while passing the setting along produces a request that the API rejects with a 400 error.
4. **Return complete responses.** Hand back thinking blocks even when their text is empty, along with the `input_transformations` array. An empty-text block isn't defective: its `signature` carries the reasoning in encrypted form, and callers have to send it back on later requests.
5. **Test in strict mode.** Run multi-turn conversations through the gateway with `prefix_mismatch_behavior` set to `"error"`. That value produces the error on every model with preserved thinking, so a rewrite that fails the check is visible in the test run.